**Q: When I finish the "Ship Your First Managed Agent" workshop, I can just have the coding agent delete my cloud resources with direct API calls, right?**

No. The workshop's `AGENTS.md`, in Anthropic's anthropics/cwc-workshops repository, tells the coding agent not to delete or archive anything through the API itself. A provided script does that safely:

```
python cleanup.py
```

A neighbouring rule in the same file covers the API key. The coding agent must never print it, log it or paste it, and it must never put the key in a prompt, an event or a resource. Asking it to echo the key for debugging would run against that rule, just as a hand-written delete call would run against the first.